**When a RAG answer passes or fails in the Claude Cookbook evaluation**

An answer that says essentially the same thing as the reference in different words should be marked correct. One that leaves out any critical piece of information from the reference, or that directly contradicts it, should be marked incorrect. These are the instructions that the Claude Cookbook guide on retrieval augmented generation (RAG) gives to the grading model, Claude Sonnet 5.5, together with the question, the correct answer and the generated answer. The technique of having a model grade outputs is called LLM-as-judge, and these rules make up the judge prompt inside the Python function `evaluate_end_to_end`.